Claude surveys, a beta feature on Enterprise plans for asking users short in-product questions, can be created and viewed by three built-in roles: Primary Owners, Owners, and Admins. Users on custom roles can create and view them too, provided the role grants Analytics view access. Surveys live in the Analytics section, and organizations using customer-managed encryption keys (CMEK) can't use them while the beta continues.